**Q: Is `speed: "fast"` safe as a global default in our client wrapper? We call several models through Claude Models on Google Cloud (Anthropic managed).**

No, set it per model, because fast mode support on this platform varies:

- Claude Opus 5.5, Claude Fable 5.2 and Claude Mythos 5.2 have it in Messages API requests.
- Claude Opus 5 doesn't have it here. Its fast mode exists only on the Claude API, in Messages and Managed Agents.
- Claude Opus 4.6 returns a 400 when a request contains `speed: "fast"`.
- Every other model is unconfirmed, so test it before relying on it.

An allowlist of the first three models suits a Messages wrapper. For Managed Agents on this platform the list is shorter: Claude Opus 5.5 only.